**Q: If I tag Claude on a GitHub issue, is it going to flood the thread with a dozen status comments?**

No. Claude Code Action, the GitHub action in the repository anthropics/claude-code-action, has Claude communicate through one comment. Claude posts an initial comment and then keeps updating that same comment with its progress and its results. Posting multiple comments is listed among the things Claude cannot do: it acts only by updating its initial comment. If you want to follow along while Claude works, or read the outcome when it finishes, look at that first comment, because both appear there.